**Our office proxy inspects TLS traffic and Claude Code fails certificate verification. I always just set `NODE_TLS_REJECT_UNAUTHORIZED=0` for Node tools. Okay here?**

No, don't set it. `NODE_TLS_REJECT_UNAUTHORIZED=0` turns certificate validation off entirely instead of teaching Claude Code which certificate authority to trust.

Check the text of the SSL certificate error. If it tells you to set `NODE_EXTRA_CA_CERTS`, and you are behind a TLS-inspecting proxy or your organization uses a private certificate authority (CA), export your organization's CA bundle and give Claude Code the path to it:

```text
NODE_EXTRA_CA_CERTS=/path/to/ca-bundle.pem
```

Replace the example path with the location where you saved the exported bundle.